Keeping a request small matters when a PDF is big, since Claude's size limit (128 MB on the first-party Claude API, varying by platform) counts the entire payload. One way to shrink the payload is to upload the PDF separately and send only a reference to it. Failures before the page limit remain possible with large PDFs under this approach. The upload goes through the Files API, and the reference used in the request is the `file_id`.